The `output-300k-2026-03-24` beta is not supported on Claude Opus 5.6 or Claude Sonnet 5.6. On the models that do support it, this beta raises the `max_tokens` cap to 300,000 for Message Batches, the Claude API feature that processes groups of Messages API requests asynchronously. In the Claude Java SDK it is turned on with `.addBeta("output-300k-2026-03-24")` on the beta `BatchCreateParams` builder, but that option is meant for supported models and excludes these two.